**Signed out everywhere, with a half-empty chat list**

Minutes after clicking "Move now," Sofia, an HR generalist, finds herself logged out of Claude on her laptop and her phone. When she gets back in, the chat list looks thin, and she needs yesterday's onboarding conversation for a meeting.

All of this is normal after migrating a personal Claude account to a Team or Enterprise organization. The migration usually takes a few minutes. When it's done, she is signed out on all her devices and signs in again with the same email address. The chat list can then take a little while to fill in.

She doesn't have to wait for the list. Searching by chat title works right away, so she can type the onboarding chat's title and open it. If chats still seem to be missing, she can sign out, sign back in, and search again.